**First check: does the platform drop duplicate spans?**

Before building a token report on Claude OpenTelemetry data, find out whether the observability platform removes duplicates by itself. Delivery can repeat a span, for example on a retry, and a repeated span adds its token usage to the sum again. If the platform keeps every copy, the report has to do the deduplication, counting each span once by the combination of its trace ID and span ID.